**Keeping relaunched workflow runs repeatable**

A relaunched Claude Code dynamic workflow should issue the same `agent()` calls it issued before, so its JavaScript script cannot draw on the clock or on randomness. A timestamp belongs in the workflow's input instead, which the script reads from the `args` global:

```javascript
const timestamp = args.timestamp
```

Here the workflow was invoked with a configuration object containing a `timestamp` value. To enforce repeatability, Claude Code makes three expressions throw within the script: `Date.now()`, `Math.random()`, and a no-argument `new Date()`.